The owner of a small machine shop has an old lathe with no sensors on it and no maintenance software linked to Claude. When the lathe fails, he wonders whether a diagnosis tool can do anything for him at all.

The `breakdown-to-next-report` skill in Anthropic's Claude for Manufacturing plugin requires no connector, and it runs with no sensor data and no connector at all. More sources are read when they exist. If a CMMS (computerized maintenance management system) connector is connected, the skill reads it for assets, history and PM (preventive maintenance) plans; Limble is the skill's worked example of such a connector. It also reads a historian export, meaning the recorded sensor data, and uploaded photos. The shop owner can start by reporting the breakdown in conversation and uploading pictures of the lathe.